**The `draining` bucket status**

`draining` is the Admin API status of a customer-owned Amazon S3 bucket in Enterprise Frontier Safeguards (EFS, beta) after it has been detached from the last workspace that used it. The status doesn't end by itself. Two actions move a bucket out of `draining`: attaching it to a workspace again, or deleting its External Storage, which is Anthropic's record of the bucket. The Claude Console shows the same state as **Draining** under **Storage destinations**.